**BM25 tool search, Go SDK: exact `Type` value?**

*Have `ToolSearchToolBm25_20251119Param`. What goes in `Type`?*

Assign `anthropic.ToolSearchToolBm25_20251119TypeToolSearchToolBm25_20251119`:

```go
anthropic.ToolSearchToolBm25_20251119Param{
    Type: anthropic.ToolSearchToolBm25_20251119TypeToolSearchToolBm25_20251119,
}
```

Watch the underscore. The BM25 identifiers in the Anthropic Go SDK separate `Bm25` from the version with `_`, and the constant contains that spelling twice. The regex variant's names, such as `ToolSearchToolRegex20251119Param`, have no underscore.

The field is required. `Type` on the two tool-search params is a string enum that the developer fills in, which makes them the exception to the `{}` shorthand that other Anthropic-defined tools accept. Once built, the param goes inside a `ToolUnionParam` under the matching `Of*` field.